Keeping a line that a file already contains adds nothing new to that file. For this reason Claude Code's privacy mod, which keeps the user's email address from going out as a client's identity, lets an Edit through when `old_string` already holds the address and an identity-declaring word; refusal needs `new_string` to meet that test while `old_string` does not. Across Write, Edit and NotebookEdit, the content being written is what gets tested, and the file's path is never part of it.